A new technician opens the structured output of a cell count and cannot see where the samples sit among all the brackets.

The flattening guide of the instrument-data-to-allotrope skill, in the Bio-Research plugin of Anthropic's knowledge-work-plugins repository, has a simplified example of ASM, the hierarchical JSON format. Here it is with one of its two samples:

```json
{
  "cell-counting-aggregate-document": {
    "device-system-document": {
      "device-identifier": "VCB001",
      "model-number": "Vi-CELL BLU"
    },
    "cell-counting-document": [{
      "measurement-aggregate-document": {
        "analyst": "jsmith",
        "measurement-time": "2024-01-15T10:30:00Z",
        "measurement-document": [
          {
            "sample-identifier": "Sample_A",
            "viable-cell-density": {"value": 2500000, "unit": "(cell/mL)"},
            "viability": {"value": 95.2, "unit": "%"}
          }
        ]
      }
    }]
  }
}
```

The `cell-counting-aggregate-document` holds a `device-system-document` and a `cell-counting-document` array. Inside that array, the `measurement-aggregate-document` carries the analyst, the measurement time and the `measurement-document` array, where the samples are. Quantities are objects with `value` and `unit`. When the file is flattened, each sample becomes one CSV row.